Reading all the memories in a store on Claude Platform on AWS, or browsing their version history, takes no permission beyond the one for reading store metadata. Requests to `/v1/memory_stores/{id}/memories` and `/v1/memory_stores/{id}/memory_versions` made with GET fall under the same AWS IAM action, `GetMemoryStore`, in the `aws-external-anthropic` namespace. A principal attached to `AnthropicInferenceAccess`, `AnthropicLimitedAccess` or `AnthropicReadOnlyAccess` receives it, since each of those managed policies contains a `Get*` wildcard that includes the action.